**Limits on inbox access during a contract review**

While reviewing a contract fetched from Gmail, Claude is told to stay with the emails that relate to that contract and not to trawl the inbox generally. Writing email is off limits too: Claude must not send a reply or draft a message during the review workflow. These two restrictions belong to the contract-review skill of Anthropic's Small Business plugin, which states them in its reference file `gmail-fetch.md`.